Face drift is an occasional side effect when nano-banana-2 edits an avatar image into a hard new angle. Because that edited image becomes the reference for a Seedance 2.0 video segment, the person's identity has to be verified first, and a drifted edit has to be regenerated before submission. The QuickDesign skill's UGC video pipeline for talking-avatar promos lists skipping this identity check among the things not to do.